**Q: I've been asked to change Anthropic Human Review for one workspace before tomorrow's launch, and to make future workspaces match. What role do I need, and how much lead time?**

You need to be an Organization Admin. Open the Data retention page at platform.claude.com/data-controls/retention and configure Anthropic Human Review, the review of automated safety findings by Anthropic's team, for that workspace. Allow up to 2 hours for the change to apply.

For future workspaces, set a workspace policy on that same page. It enforces your Anthropic Human Review settings across the organization's new workspaces.

Workspaces that use Enterprise Frontier Safeguards always have review off. On Claude Platform on AWS and Claude Models on Google Cloud (Anthropic managed), Enterprise Frontier Safeguards is the only way to turn it off.